The effort setting on the Claude API (`output_config.effort`, on models that expose it) scales thinking and tool-call depth without changing the model. For research and knowledge work, Anthropic's published runs showed nearly flat effort curves. The `low` level gave up a few points of accuracy for a third to a half off cost per task. The `medium` level matched the accuracy of `high` for noticeably less money, and `high` bought nothing measurable over `medium`. Lower effort also ran faster. These results are directional, and per-model figures change with each model release.